Moving a project to the next minor release of Anthropic's Rust SDK may require code changes. The SDK, published as the `anthropic` crate, is in beta, and until it reaches version 1.0 its minor releases are allowed to break existing code. To interpret what a given version number signals, use the scheme that the SDK follows: SemVer as Cargo defines it, described at https://doc.rust-lang.org/cargo/reference/semver.html.